**I suspect I fat-fingered a hostname in my Claude Code sandbox config. Is there something that checks for typos, or do I proofread every line?**

Claude Code can check for you. Version 2.1.361 (January 6, 2027) added a check for mistyped hosts in two places: sandbox site lists and `domain:` rules. Two commands expose the check, and they do different jobs. From your shell, this one lists the mistyped hosts:

```
claude doctor
```

Inside a Claude Code session, this one offers to fix them:

```
/doctor
```

Use `claude doctor` when you want to see which hosts look wrong, and use `/doctor` when you want Claude Code to offer the correction.